A moving company's booking site calls Claude to tag incoming requests as local or long-distance, to condense a customer's inventory notes for the crew, and to run an agent that schedules trucks. Before a prompt rewrite, the developer starts a single test file mixing all three, planning to average the scores.

Evals for Claude-powered apps work at one flow per eval. A classifier, a summarizer and an agent loop need different inputs and different grading, so a grand unified benchmark is the wrong target. The question to settle is which use-case needs a number first. If the rewrite concerns the inventory summaries, that flow gets the eval: its own set of input examples, its own way of running the app on each, and its own grading method. Tagging and scheduling are separate flows and are left for separate evals.